Zoom is a computer use capability supported by Claude 4.6 and 4.7 models. It lets the model inspect specific screen regions at higher resolution before clicking. Anthropic's May 13, 2026 guide "Best practices for computer and browser use with Claude" recommends it for dense UIs, and it is switched on with `enable_zoom` in the tool configuration:

```python
{
    "type": "computer_20251124",
    "name": "computer",
    "display_width_px": 1280,
    "display_height_px": 720,
    "enable_zoom": True
}
```